If a wrapped MCP server stops answering mid-call, a Claude Managed Agents self-hosted worker (beta) whose MCP client lacks a timeout produces no error tool result right away. The error comes only once a fallback limit runs out, and which limit that is depends on the SDK the worker uses. That SDK-specific fallback is called the backstop. To avoid depending on it, give the MCP client its own timeout.